# Worked example: releasing held seats in the ACME Tickets portal

This walkthrough follows the first three sample portal turns of the entertainment demo in anthropics/commerce-agents. The portal's job is to show each event's pacing, to stage hold releases, price moves and promotions, and to apply them from a preview card to the seats sold on the storefront. The whole sample conversation can be run with one command:

```bash
scripts/smoke_chat.py --vertical entertainment --merchant
```

Without `--merchant`, the same script runs the three storefront turns.

**Turn 1.** "How is the Friday Headliner show pacing against comparable events?" The example's pacing function is `present_event_pacing` in `api/event_pacing.py`, which presents sell-through per tier against the comparable baseline, hold buckets and waitlist depth. It is one of three presentation functions in the example. The others are `present_venue_map`, for the room's tiers with live prices and counts, and `present_hold`, for held lines and their countdown.

**Turn 2.** "Release sixty of the promoter-hold seats on the Upper Terrace so they're on sale for the final stretch. Show me the release before it goes live." In `MockTicketingMerchant`, the `MerchantBackend` in `api/mock_merchant.py`, stock means the open count, and a restock releases held seats through `add_capacity`.

**Turn 3.** "Good — apply the release." By default this turn applies nothing until the change is approved on its card, because the preview card's button is what applies it. Setting `MERCHANT_REQUIRE_HOST_APPROVAL=0` lets an approval given in chat apply the change.

Two more backend rules matter for other requests. A price move keeps the fee lines fixed, and pausing a tier raises `ChangeNotApplicable`.